Threads still waiting on an engineer's reply, and the discussions and decisions relevant to their work, can surface while a daily standup update is being prepared. This requires that a chat tool be connected. Once it is, Claude's instructions are to scan for those discussions and decisions and to flag the threads needing a response. The skill that sets this out is `/standup`, from the Engineering plugin in Anthropic's `anthropics/knowledge-work-plugins` repository.